Tomás has an afternoon of small chores in a game project: renaming variables, fixing typos in dialogue strings, bumping a version number. He wants Claude Code to stop spending on deep reasoning for edits this simple.

The control he needs is the effort level. Extended thinking is on by default in Claude Code, and its tokens are billed as output tokens, so lowering effort on simpler tasks reduces cost. He can change the level with a command at the prompt:

```text
/effort
```

The effort level can also be lowered in `/model`. Turning thinking off in `/config` is an alternative, but it depends on whether his model and provider allow it, so Tomás should check that first. Thinking significantly improves complex planning and reasoning, which makes the lower level a choice for simpler tasks.